**Where a Claude Code bug report ends up**

An archive under `~/.claude/feedback-bundles/` is what Claude Code produces when you file a report on a third-party provider or without Anthropic credentials, and forwarding that local archive is your job. A user signed in to Anthropic on a first-party connection has the report delivered to Anthropic instead. Before anything is sent, you pick the amount of session history and approve a consent screen. The command that reports a bug or shares a conversation this way is `/bug [report]`, whose alias is `/share`.